A print shop's job-quoting assistant has just been redeployed with the right tunnel ID. Then the administrator reports that this deployment's signing authority is marked as revoked on the tunnel it now belongs to.

When an Owner finds an install's certificate authority (CA) fingerprint revoked under **Certificates** on the correct Claude Enterprise MCP tunnel, the CA that setup created is replaced at that point. The developer also records the old fingerprint.

The cleanup needs that record. Where a wrong tunnel is involved, the old fingerprint is the one compared against that tunnel's installs, stopped ones included. It also identifies the CA that an Owner revokes on the wrong tunnel's page, unless another install there prints the same fingerprint, in which case the CA is kept. These steps cover research preview tunnels only on release 3.0.0 or later.